An organization that has run out of credits or hit a spend limit can see Claude Managed Agents (beta) calls under the `auto` permission policy denied with no determination made; the event records `deny` with `reason_code` `indeterminate`. A denial because the server judged the call high-risk is recorded as `deny` with `high_risk`. A call that waits for your approval because the server came to no determination is recorded as `ask` with `indeterminate`, giving this `evaluation` object:

```json
{"type": "auto", "evaluated_permission": {"type": "ask", "reason_code": "indeterminate"}}
```